`model.speed` reports the inference speed mode of a Claude Managed Agents agent in the `anthropic_beta_agent` data source of the Anthropic Terraform provider. Its available values are "standard", the default, and "fast". The `fast` mode provides significantly faster output token generation at premium pricing. Not all models support `fast`, and invalid combinations are rejected at create time.

```hcl
output "speed" {
  value = data.anthropic_beta_agent.example.model.speed
}
```